**Europe and the United States compared in the claude-for-legal currency watch**

The product-legal plugin in Anthropic's claude-for-legal repository has a watch list, `references/currency-watch.md`, of legal areas that change quickly. In the entries compared here, as verified in May 2026, the European items come with a stated status or date, while the US items mostly come with an instruction to check.

| Topic | EU or UK | United States |
|---|---|---|
| Platform and intermediary liability | Enforcement of the EU Digital Services Act (DSA) is described as ramping. | The Supreme Court has taken cases on Section 230, so the latest status should be checked. |
| Age-appropriate design codes (AADCs) | The UK AADC was in force. | California's AADC (AB 2273) was enjoined, and multiple other state AADC-style laws were pending or in force. |

Three events support the DSA entry: a €120M fine against X in December 2025, a formal investigation of Snapchat in March 2026, and preliminary findings on TikTok and adult platforms in April 2026. The practical point drawn from them is conditional. If a product serves EU users, its DSA obligations are actively enforced.

On the US side, the file asks for the current status of *NetChoice v. Bonta* to be verified in connection with the California injunction. It also lists the Kids Online Safety Act (KOSA) and other federal children's online safety bills as changing frequently and needing a status check.

AI-related questions show the same contrast. For the EU AI Act's transparency obligations there is a date: December 2, 2026, on a shortened timeline in which the Digital Omnibus set the grace period at 3 months. For Section 230 the file gives a caution: any reliance on §230 for AI-generated content is contested.